Two contractors built different screens of a transit app, and Omar, the QA tester, notices that the buttons do not match. Riders have also mentioned faint gray text and tiny tap areas. He wants both kinds of problem checked in one review.

The last two dimensions of the design-critique skill address them. The skill is part of the Design plugin in Anthropic's anthropics/knowledge-work-plugins repository. Its Consistency check asks whether the design follows the design system, whether spacing, colors and typography are consistent, and whether similar elements behave similarly. Its Accessibility check covers four items: color contrast ratios, touch target sizes, text readability and alternative text for images.

Omar's mismatched buttons belong under Consistency. The faint text is a matter of contrast and readability, and the small tap areas are a matter of touch target size, all under Accessibility. He can submit the screens through `/design-critique`.